`_meta.ui.visibility` is the field that the `build-mcp-app` skill's directory checklist (`mcp-server-dev` plugin) requires on helper tools, meaning tools that only an MCP app's widget uses, such as geometry or image fetchers. For a Claude connector directory submission, these tools carry the value shown here:

```
_meta.ui.visibility: ["app"]
```

With that setting, they don't appear in Claude's tool list.